**Validate tool calls** and **Send file content** each have a parent switch in Inference hooks, the Claude Enterprise feature that asks your AI security server for allow or deny verdicts. **Validate tool calls**, which sends tool calls to the server, works only while **Check prompts and tool calls** is on; otherwise it shows as off and can't be changed. **Send file content**, which adds the whole file to file frames, can be turned on only while the beta switch **Check files** is on.